A portfolio analyst prepares a chart of strategy returns next to a market index for a client presentation and needs the cautionary text that goes under it. The compliance checklist in Anthropic's Claude for Financial Advisors plugin, a July 2026 snapshot of the rules, offers this performance template:

```
Past performance is not a guarantee of future results. All investing involves risk, including possible loss of principal. Performance shown is net of fees unless otherwise stated. [Benchmark] shown for comparison; you cannot invest directly in an index.
```

The text makes four points: history guarantees nothing, principal can be lost, figures are net of fees unless marked otherwise, and the benchmark is only a comparison that no one can invest in directly. The analyst replaces the bracket with the index name and adapts the wording to the firm's approved language.